Cache reads in Claude prompt caching are exempt from input-token rate limits on most models on the Claude API, with Haiku 3.5 as the documented exception. Tokens served from a stored prefix therefore don't use up the limit on those models. Holding an entry alive through an idle gap turns the next request into a read, which both lowers its cost and can raise the application's effective throughput.